**One disagreement sends the rubric back**

Imagine that the owner of a Claude-powered app reads five trial grades and disputes just one. That single mismatch is enough to hold the eval's grading back: the criteria get another revision, and new cases are graded for review. The loop repeats until human and grader agree. Along the way, the owner also looks for blind spots in the grader and for penalties on things that don't matter to them. An explicit yes on the final version completes approval of the grading method.